**Q: Am I stuck with the built-in toolset when I use the SDK's self-hosted worker? I figured it was fixed.**

It is not fixed. In the Anthropic Python SDK, `client.beta.environments.work.worker(...)` accepts the same tool type as `client.beta.messages.tool_runner`, so you can filter or extend the defaults. Its `tools` argument is a factory that is called once per claimed session with that session's tool context, an `AgentToolContext`. The defaults come from `beta_agent_toolset_20260401(env)`. This example from the claude-quickstarts Modal demo drops `grep` and adds a custom tool decorated with `@beta_async_tool`:

```python
from anthropic.lib.tools import beta_async_tool
from anthropic.lib.tools.agent_toolset import AgentToolContext, beta_agent_toolset_20260401

@beta_async_tool
async def fetch_url(url: str) -> str: ...

def tools(env: AgentToolContext):
    # drop grep, add a custom tool
    return [t for t in beta_agent_toolset_20260401(env) if t.name != "grep"] + [fetch_url]

client.beta.environments.work.worker(..., tools=tools)
```